Joining, leaving, errors and passwords are covered by six declarations in the Zoom Video SDK for Windows callback interface, `IZoomVideoSDKDelegate`, as the partner-built Zoom plugin in Anthropic's knowledge-work-plugins repository lists them. A needed or wrong password comes with an `IZoomVideoSDKPasswordHandler* handler` through `onSessionNeedPassword` or `onSessionPasswordWrong`. An error brings both an error code and an integer detail code through `onError`. A departure is signalled by `onSessionLeave`, which exists with and without a leave reason, and a join by `onSessionJoin()`.

```cpp
virtual void onSessionNeedPassword(IZoomVideoSDKPasswordHandler* handler) = 0;
virtual void onSessionPasswordWrong(IZoomVideoSDKPasswordHandler* handler) = 0;
virtual void onError(ZoomVideoSDKErrors errorCode, int detailErrorCode) = 0;
virtual void onSessionLeave(ZoomVideoSDKSessionLeaveReason eReason) = 0;
virtual void onSessionLeave() = 0;
virtual void onSessionJoin() = 0;
```